The technology head of a tutoring charity must pick a language model for an assessment tool and wants to see how a larger organization made the same decision. Pratham, the education nonprofit behind the Anytime Testing Machine, chose Claude after running evaluations across multiple models. Its AI Lead, Sravana Chandra, named the tasks on which the choice rested: "Claude did consistently well across tasks including question generation, checking the quality of generated questions, grading, and feedback." He or she reading this will find a second reason in Chandra's next sentence: "This, along with Anthropic's focus on safety and responsible AI, led us to choose Claude over other LLMs." The judgment is Chandra's, given in the Claude customer case study on Pratham, and it reflects Pratham's own evaluations.